Hana's Claude Code slash command copies a file to the clipboard on her Mac, but a Linux user reports that it fails. It calls `pbcopy`, which is macOS-specific.

Three Distribution Design principles in the marketplace guidance of the plugin-dev plugin's command-development skill (`marketplace-considerations.md`, anthropics/claude-plugins-official) bear on this. A distributed command should be universal, working across platforms and environments. It should be self-contained, with minimal dependencies and clear requirements. It should also be graceful, degrading gracefully when features are unavailable.

The guidance replaces the bare `pbcopy` call with detection:

```markdown
if command -v pbcopy > /dev/null; then
  pbcopy < file.txt
elif command -v xclip > /dev/null; then
  xclip -selection clipboard < file.txt
elif command -v clip.exe > /dev/null; then
  cat file.txt | clip.exe
else
  echo "Clipboard not available on this platform"
fi
```

Each available tool is tried in order, and the final branch prints a message when none is found.